After a reorganization, a translation agency's buckets all get created in a new shared AWS account. The developer of its internal glossary assistant worries that the bucket has to stay in the older account, the one the agency used when it signed up for Claude Platform on AWS.

It doesn't. Enterprise Frontier Safeguards (EFS, in beta) requires your own bucket, which you add through the **Connect storage** dialog after selecting **Organization** on the Claude Console's Data retention page. That dialog fills in **AWS account ID** with the ID of the sign-up account as a default. To create the bucket in a different AWS account, overwrite the value with that account's ID.

Here the developer enters the shared account's ID. Workspaces can use the bucket after **Test setup** passes.